Two levels of nesting appear in the Python call that registers an end customer as a Claude API user profile. The customer's name and access type are passed directly to `client.user_profiles.create`, as `name` and `access_type`. A reference value like `"cust-123"` goes one level deeper: it is an entry in a dictionary, under the key `reference_id`, and that dictionary is passed as `external_user_details`.

```python
profile = client.user_profiles.create(
    name="Example Corp",
    access_type="passthrough",
    external_user_details={"reference_id": "cust-123"},
)
```